**Dynamic workflows and what each agent consumes**

Dynamic workflows let Claude Managed Agents (beta) put many agents on one job, working through its pieces in phases. They suit jobs that call for a team of agents or that fan out. Every agent in a run uses tokens, and for that reason the session needs a budget. A Managed Agents budget's amount is expressed in cents, so "500" means $5. Managed Agents is not available on every platform.